**Since the Claude for Manufacturing setup accepts confidential rates in chat, can I paste an API key there too while I'm at it?**

No. The commercial rates questions in the plugin's `onboarding` skill accept sensitive business figures such as labor rate, burden rate, margin rules and downtime cost per hour, but the skill states that credentials are never taken this way. If someone pastes a token, a password or an API key in the middle of that group of questions, the skill directs Claude to refuse it and never repeat it. The handling follows the plugin's `shared/secret-config.md` file, which also holds the storage rule for the commercial rates themselves.